A data engineer at a logistics company is designing a warehouse table for events about people asking to join the company's Claude organization. She has drafted columns for a request ID, a reason and a count of requests cleared at once, and she cannot find values to put in them.

Those columns would stay empty. In the Compliance API activity feed, `GET /v1/compliance/activities`, four join request types have no fields of their own: `org_join_request_created`, `org_join_request_dismissed`, `org_join_request_instant_approved` and `org_join_requests_bulk_dismissed`. Each one carries an `actor`, which can be an `APIActor`, a `UserActor`, an `UnauthenticatedUserActor` or one of nine other kinds, plus the optional `type`, `id`, `created_at`, `organization_id` and `organization_uuid`. One narrow table therefore fits all four types. Every column other than the actor should accept missing values, and the two organization fields can also be null.